**Brand-new projects can be briefly invisible to project tags calls**

Seconds after a project is created, the Claude Admin API's project tags endpoints (beta) may report that they can't find it. The condition is short-lived, and your own code has to send the request again because the SDK has no automatic retry for it. Limit that logic to freshly created projects. For an older project, or for a tag key that can't be located, check the ID, and don't resend the project request. The status in all of these cases is `404`.